**Decision guide: what Claude settles alone in the single-agent-loop-kit baseline, and what goes to the person**

In Step 1 of the skill in Anthropic's single-agent-loop-kit, Claude scores the current multi-agent system before anything changes. Several situations call for a choice about who acts.

**A baseline task fails.** Claude reads every failing task and decides whether the app failed or the eval is wrong.

**A check has a bug.** Claude fixes it, and fixes it immediately. Changing the eval later would make the earlier numbers useless.

**An expected outcome looks wrong.** Claude leaves it alone. It lists the task at the check-in after the baseline, describes what the system did instead, and lets the person decide. Without that rule the eval drifts toward whatever the system does today, bugs included.

**The probe errors.** The probe is the small first run that confirms the credential, the app's access to the model and the model's acceptance of its requests. On an error Claude stops and works it out with the person, without trying other models or request shapes.

**No trace export exists.** Normally this command lists the sets of agents that run together in production, the baseline tasks that ran each whole set, and whether they pass:

```bash
python3 <skill folder>/scripts/chain_coverage.py <traces file> .claude/hillclimb/<flow> baseline --exclude <router>
```

Without traces, Claude takes the chains from the router's rules and from the prompts that mention other agents, and says that they are inferred.

**The eval has a gap.** For a chain or break with no task, or a task that does not grade the end, Claude writes a task or has `/claude-api build-eval` extend the set, and lists it in `PLAN.md`. It does not add the task yet. After the person agrees at the check-in, the new tasks run on the unchanged system so they have a baseline row.